A trainer writing an onboarding guide for new hires at a brokerage needs to explain what happens when someone starts an industry report but forgets to say which industry. The tool in question is the sector command, a slash command in the equity-research plugin of Anthropic's anthropics/financial-services repository on GitHub, and its instructions to Claude cover both cases:

> If a sector is provided, use it. Otherwise ask the user which industry to cover.

When a new hire types a sector or industry name as the argument after the command, Claude is told to use that sector for the report. When the argument is left empty, the instructions have Claude ask the user which industry to cover. Her guide can say that naming the industry up front skips the question, and that omitting it leads to a prompt for the missing detail.